# Worked example: following an echo task in MCP SEP-2322

This trace follows the echo tool example from the persistent (Task-based) workflow of Model Context Protocol proposal SEP-2322, Multi Round-Trip Requests (created 2026-02-03). The SEP is Final and kept as a historical record, so the current MCP specification governs wherever the protocol has since changed.

**Starting the task.** The client adds a `task` object to the `tools/call` params:

```json
{
  "jsonrpc": "2.0",
  "id": 1,
  "method": "tools/call",
  "params": { "name": "echo", "task": { "ttl": 60000 } }
}
```

The reply holds `result.task`, with `taskId`, `status` set to `"working"`, `statusMessage`, `createdAt`, `lastUpdatedAt`, `ttl` and `pollInterval`.

**Checking the status.** Periodically, the client sends the `taskId` in a `tasks/get` request:

```json
{
  "jsonrpc": "2.0",
  "id": 2,
  "method": "tasks/get",
  "params": { "taskId": "echo_dc792e24-01b5-4c0a-abcb-0559848ca3c5" }
}
```

The server answers:

```json
{
  "id": 2,
  "jsonrpc": "2.0",
  "result": {
    "taskId": "echo_dc792e24-01b5-4c0a-abcb-0559848ca3c5",
    "status": "input_required",
    "statusMessage": "Input Required to Proceed call tasks/result",
    "createdAt": "2026-01-27T03:38:07.7534643Z",
    "lastUpdatedAt": "2026-01-27T03:38:07.7534643Z",
    "ttl": 60000,
    "pollInterval": 100
  }
}
```

This response says that input is needed but not which input. To discover that, the client calls `tasks/result` with the same `taskId`.

**Finishing.** After supplying its answers through `tasks/input_response`, the client goes back to polling `tasks/get`. A later result has the same fields, with `status` set to `completed`. The client then calls `tasks/result` a second time and receives the final content, the text "Echo: Hello World!". One method thus serves two purposes in this trace: the first `tasks/result` call returns the input requests, and the second returns the outcome of the task.